**Questions and answers: versions of the Anthropic PHP SDK**

**Which Claude API version do my PHP requests use?**
Each request to the Claude API uses an API version. With the Anthropic PHP SDK, it is the version that was current at the time your SDK's major version was released.

**How do I get onto a newer API version?**
Upgrade the PHP SDK to a new major version. The major version is the first number in a release such as 1.0.0.

**Which release introduced API version `2026-10-21`?**
Version 1.0.0 is the first release of the PHP SDK to use `2026-10-21`. Releases earlier than 1.0.0 do not use it.

**What versioning scheme does the package follow?**
It follows SemVer (semantic versioning) conventions.

**Is a change to the SDK's type annotations a breaking change?**
Improvements to the PHPDoc type definitions are considered non-breaking. PHPDoc types are written in doc comments and are non-runtime, so they describe the code without being enforced when it runs. An improvement to them does not need a new major version.

**What is the package called, and where is its code?**
On Packagist the SDK is published as `anthropic-ai/sdk`, which is the name Composer installs:

```bash
composer require "anthropic-ai/sdk" "guzzlehttp/guzzle:^7"
```

The second package in that command is Guzzle, the recommended HTTP client. The SDK's code is hosted on GitHub in `anthropics/anthropic-sdk-php`.